An open-source maintainer has a habit when he wants help with a contribution: he copies the changed lines into a chat window, pastes the other reviewers' remarks underneath, and types out whether the automated checks passed. It takes several minutes, and the pasted lines leave out the code around them.

Claude Code gathers that material itself. Given a pull request with `/pr [URL]`, it fetches three things: the diff, the review comments and the CI status, meaning the result of the continuous integration checks. It then reads the changed files in their full repository context, so it sees more than the edited lines.

```
> /pr https://github.com/example/api/pull/4471
```

The GitHub CLI has to be authenticated first, which takes one run of `gh auth login`. Once the pull request is loaded, the maintainer asks whatever he wanted to know about it.